Rosa is building an MCP server for a recipe app. As a cook types "tom" into an ingredient argument, she wants the client to offer suggestions, and she isn't sure what shape her server should send back.

In the Model Context Protocol (MCP) 2026-07-28 schema, the client asks for suggestions with a `completion/complete` request, and the server answers with a `CompleteResult`. Two fields are required: `resultType`, a string, and `completion`, an object that holds a required `values` array of strings plus an optional `total` number and an optional `hasMore` boolean. A `_meta` field of type `ResultMetaObject` is optional, and the interface also allows additional keys.

Rosa's reply can be as small as this:

```json
{
  "resultType": "complete",
  "completion": {
    "values": ["tomato", "tomatillo"]
  }
}
```